**Briefing: the Lindo AI plugin for Claude**

Lindo AI is a website builder platform for agencies, according to its listing in the Claude marketplace on claude.com. The marketplace lists it among the plugins, and the listing calls the product an extension. Its one-line summary reads: "Create websites, pages, and blog posts with AI. Manage clients and credits." The listing also carries an "Add to Claude" link.

**What the extension does.** The listing describes two kinds of work. The first is building: a user can create websites, pages and blog posts using AI directly from Claude. The second is administration: the same user can manage clients, assign websites, generate magic login links and allocate credits. In the listing's words, this happens "all without leaving the conversation."

**What the extension contains.** The Lindo AI extension provides ten tools, which are the named actions it makes available in Claude. The listing gives them in this order:

1. `create_website`
2. `create_page`
3. `create_blog`
4. `publish_blog`
5. `list_websites`
6. `create_client`
7. `list_clients`
8. `assign_website`
9. `generate_magic_link`
10. `allocate_credits`

Four of the ten names begin with `create_` and two begin with `list_`. The remaining four each start with a different verb: publish, assign, generate and allocate.